**After a compaction, do I need to paste the memory notes back into the conversation?**

I figured compaction wipes everything, so I was about to write code that re-injects Claude's notes each time.

**Answer:** You can skip that code. Compaction replaces only the older messages with a summary from Claude, and it leaves the system prompt alone. When the memory tool is in your tools list, the Claude API adds text to the system prompt telling Claude to view the memory folder first, and that text is still there after a compaction. Claude can then send a `view` command for a note, such as a rule to leave the payments folder alone, and your code returns it. This works only for details that were saved in memory.